**Approvals policy files and automatic Code Reviews**

A Claude Approvals policy file, written as a list of rules in `.claude/approvals.yml`, sets how many people must approve a change to a path on GitHub and where Claude may approve. Adding one has a side effect on Code Review, the Claude Ship agent that reviews pull requests automatically. Those automatic reviews normally stop on a pull request whose changed files are each under a directory with a policy file. The exception is a rule for those files that names the `claude/code_review` classifier. Approvals is in public beta on Team and Enterprise plans.